No beta flag and a price of $8 / $40 are the terms for running Claude Opus 5.5 in fast mode. Microsoft Foundry customers reach it differently from callers of the first-party Claude API: it is a deployment of its own, and it is offered only as hosted on Azure, so Hosted on Anthropic is not an option for it. The deployment's name is `claude-opus-5-5-fast`.